**Add Project Tag Value and Update Project Tags: the write endpoints**

Add Project Tag Value and Update Project Tags are the only project tag endpoints in the Claude Admin API that write data. The first puts a value on a tag key's list, and the second sets or removes tags on a project. Both sit under `https://api.anthropic.com/v1/organizations/apps`:

```
POST /project_tag_keys/{project_tag_key_id}/values
POST /projects/{claude_project_id}/tags
```

The feature is in beta, and its beta header is `ce-project-tags-2026-10-09`.